**Four reasonable guesses that are wrong in the Anthropic Go SDK**

Developers who write Go against the Claude API often extrapolate from names that they have already seen. The four guesses below fail.

**Guess 1: a beta assistant message has its own constructor.** `NewBetaAssistantMessage` does not exist. After a call to `client.Beta.Messages.New`, Claude's reply is carried into the following turn by converting the response and appending it to the history:

```go
params.Messages = append(params.Messages, resp.ToParam())
```

**Guess 2: one beta turns on every context edit.** Context edits are the beta instructions listed under `ContextManagement`, and their betas differ. Compaction (`BetaCompact20260112EditParam`) requires `compact-2026-01-12`. Clearing tool uses (`BetaClearToolUses20250919EditParam`) and clearing thinking (`BetaClearThinking20251015EditParam`) require `context-management-2025-06-27`, and `compact-2026-01-12` is the wrong value for them.

```go
Betas: []anthropic.AnthropicBeta{"context-management-2025-06-27"},
```

**Guess 3: a compaction summary is harmless debug output.** With the compaction beta, a response can contain a `BetaCompactionBlock`, and the summary in it may hold secrets. Keep it off the screen and out of logs. Code that wants to know whether the block arrived tests its type and ignores its value:

```go
if _, ok := block.AsAny().(anthropic.BetaCompactionBlock); ok {
    fmt.Println("compaction block")
}
```

**Guess 4: a document source needs its media type spelled out.** With `anthropic.NewDocumentBlock`, the helper that builds document blocks, `MediaType` and `Type` are set automatically. A literal such as `anthropic.URLPDFSourceParam{URL: "https://..."}` or `anthropic.PlainTextSourceParam{Data: "..."}` is complete as written.